**What can Claude actually do for an HR team, and does it end up deciding things about employees?**

Once Claude has access to your HR tools and files, it can help create four kinds of work. It builds documents and decks from your own templates, such as an onboarding plan, a policy update, or a leadership readout. It writes drafts that you finish with the people involved. It produces work that follows your policies and templates. It also handles routine requests, such as a plan for each new hire or a quarterly survey readout, which you save as skills (saved instructions for one task) that your team can run again.

On the second part of your question: Claude can prepare what a decision needs, but decisions about people stay with you and your HR team.